**Q: Hi! Our Terraform config is going to cover RBAC and some Claude Managed Agents. What kind of key does each of those want with Anthropic's provider?**

They call for different credentials. In the Anthropic Terraform provider, RBAC (role-based access control) needs an Enterprise Admin API key that has that feature's scopes. Plugin marketplaces and Claude Tag follow the same rule: an Enterprise Admin API key with the scopes of the feature in question.

Claude Managed Agents resources, such as agents, environments, and vaults, need an API key or profile for the workspace. One configuration can hold more than one credential, because a second `provider "anthropic"` block with an `alias` can be selected on a resource through its `provider` argument.